The nightly sync job for a community choir's rehearsal assistant has four steps on paper: add a record for each new singer, look records up, correct changed ones, and remove those of singers who have left. The assistant runs on Claude Models on Google Cloud (Anthropic managed), which Anthropic operates.

User profiles cover most of that plan. The platform supports creating, retrieving, listing and updating them, so the first three steps are safe to build. The removal step is different: the docs don't list delete on this platform, so the job should not be designed on the assumption that it works.

One condition applies to the supported operations as well. The job must use the latest SDK client or call the organization-level base URL, because older clients fail on user profile calls here.